Picture two failing requests to the Claude API. The first names a model ID that someone made up; the second names a genuine model that has not been made available to the caller's organization. Their responses are alike, because the API keeps a model's existence hidden from anyone unable to use it. Error-handling code therefore cannot infer which case occurred. Both come back as HTTP 404 with the error type `not_found_error` and a message starting with `model: <id>`.